# How to save a Zoom video recording from a webhook

These steps follow the example in the Recording & Transcription guide of the Zoom plugin, a partner-built Claude plugin in Anthropic's knowledge-work-plugins repository.

**1. Read the event.** Take `event` and `payload` from the request body. If `event === 'recording.completed'`, read `uuid` and `recording_files` from `payload.object` and loop over the files. The handler ends with `res.status(200).send()`.

**2. Pick the video.** Recording files arrive in several formats, identified by `file_type`. According to the guide, `MP4` is video that includes audio, `M4A` is audio only, `TRANSCRIPT` is a JSON transcript, and `VTT` is a WebVTT caption file. The video example keeps only `MP4`.

**3. Authenticate the download.** A file's `download_url` requires authentication, so the request carries a Bearer token in the `Authorization` header.

**4. Stream to disk.** Request the file with axios using `responseType: 'stream'`, pipe `response.data` into a write stream, and return a promise that resolves on `finish` and rejects on `error`.

```javascript
const axios = require('axios');
const fs = require('fs');

app.post('/webhook', async (req, res) => {
  const { event, payload } = req.body;

  if (event === 'recording.completed') {
    const { uuid, recording_files } = payload.object;

    for (const file of recording_files) {
      if (file.file_type === 'MP4') {
        await downloadRecording(file, uuid);
      }
    }
  }

  res.status(200).send();
});

async function downloadRecording(file, meetingUuid) {
  const response = await axios({
    method: 'GET',
    url: file.download_url,
    headers: { 'Authorization': `Bearer ${accessToken}` },
    responseType: 'stream'
  });

  const writer = fs.createWriteStream(`recordings/${meetingUuid}.mp4`);
  response.data.pipe(writer);

  return new Promise((resolve, reject) => {
    writer.on('finish', resolve);
    writer.on('error', reject);
  });
}
```

The file is written to `recordings/`, named after the meeting UUID with an `.mp4` extension.